Processing entire codebases, analyzing hundreds of documents, or maintaining extensive tool interaction histories are the kinds of long-running agent work that Anthropic said its context management features make possible. Those features, context editing and the memory tool, were announced for the Claude Developer Platform on September 29, 2025. In the same announcement, the model that Anthropic described as the world's best for building agents was Claude Sonnet 4.5.